**Isolating the failing tag in a multi-tag request**

When a request that sets several tags on a project fails in the Claude Admin API's project tags beta, splitting it into one request per tag reveals which tag is at fault. These test requests are real changes: the accepted ones apply, which may leave the project partly tagged. The split is necessary because errors with an `error.details.error_code` value don't identify the tag responsible.